Jun, a product marketer, has a launch coming and spends each afternoon combing the tracker and three channels to learn why items have stalled. He trusts Claude's smaller tasks by now and wonders what would be worth handing over for good.

In Claude Tag, where Claude works in a team's channels, a suitable ongoing job is something a person keeps healthy over time. A launch qualifies, and so does a stream of decisions or a resource that people depend on.

Jun's afternoon routine fits the launch case closely. Claude watches the tracker and the channels, works out why something is stuck, and finds what is missing. It then brings Jun the decisions that only he can make. For this to work he has to connect the tracker and channels so Claude can read them, and tell Claude the goal and which decisions belong to him.